Kenji maintains an internal dashboard for an architecture firm that updates whenever Zoom sends it a notification. Because the address is public, he wants his server to confirm that each message really came from Zoom.

The Zoom plugin in the anthropics/knowledge-work-plugins repository describes how to verify a Zoom webhook signature. Build a message from `v0`, the `x-zm-request-timestamp` header and the request body, separated by colons. Compute its HMAC-SHA256 (a hash keyed with a secret) using the webhook secret token, in hex. Put `v0=` in front and compare the result with the `x-zm-signature` header.

```javascript
const message = `v0:${timestamp}:${body}`;
const hash = crypto
  .createHmac('sha256', WEBHOOK_SECRET_TOKEN)
  .update(message)
  .digest('hex');

const expectedSignature = `v0=${hash}`;

return signature === expectedSignature;
```

Kenji should note the two prefixes: `v0:` with a colon starts the message, while `v0=` with an equals sign starts the expected signature.